The tech-debt skill in Anthropic's Engineering plugin specifies what Claude should deliver. The first part is a prioritized list of technical debt items, with estimated effort and a business justification for each item. The second part is a phased remediation plan, and the skill requires that this plan can be done alongside feature work. The plugin is published in the GitHub repository anthropics/knowledge-work-plugins.